A security-audit tool runs Claude Opus 5.6 at its deepest reasoning settings with a generous token allowance for the job. Individual responses still end with `stop_reason: "max_tokens"`, because the request kept an old `max_tokens=4096`.

The job allowance is a task budget (beta), an advisory total for the full agentic loop, and it doesn't replace the hard per-request cap. Effort is the parameter that controls how deeply Claude reasons about each step. When using task budgets at `xhigh` or `max` effort, set `max_tokens` to at least 64k so Claude has room to think and act on each request. In Python on the Messages API:

```python
client = anthropic.Anthropic()

with client.beta.messages.stream(
    model="claude-opus-5-6",
    max_tokens=128000,
    output_config={
        "effort": "xhigh",
        "task_budget": {"type": "tokens", "total": 100000},
    },
    messages=[{"role": "user", "content": "Audit this repo for security issues."}],
    betas=["task-budgets-2026-03-13"],
) as stream:
    response = stream.get_final_message()
```